A finance manager at a crypto payments company wants oldest-first costing in general, but newest-first costing for the whole of 2024.

The tres-cost-basis skill in the TRES Finance plugin for Claude Code sets this with one GraphQL mutation, after confirming with the user:

```graphql
mutation UpdateCostBasisStrategyByDate(
  $defaultStrategy: CostBasisStrategy!,
  $strategyPeriods: [CBStrategyPeriodInput]!
) {
  updateCostBasisStrategyByDate(
    defaultStrategy: $defaultStrategy,
    strategyPeriods: $strategyPeriods
  ) {
    success
    message
  }
}
```

Both arguments are required, and the call returns `success` and `message`. Each strategy period, a date-specific override of the default, gives a `startDate`, an `endDate` and a `strategy`:

```json
{
  "defaultStrategy": "FIFO",
  "strategyPeriods": [
    {
      "startDate": "2024-01-01T00:00:00Z",
      "endDate": "2024-12-31T23:59:59Z",
      "strategy": "LIFO"
    }
  ]
}
```

FIFO sells the earliest acquired lots first and LIFO the most recent. Because the mutation replaces all periods, Claude fetches existing ones first.